**An invalid-value report where a deprecation notice used to be**

Admins of third-party (3P) Claude Desktop deployments might see an ordinary invalid-value report, with no deprecation hint, for `inferenceGatewayAuthScheme: "auto"`, the `ask-session` permission value, a header map given as a string or list, an older `managedMcpServers` entry form, or the record form of `orgPluginSettings`. None of these had been accepted since October 7, 2026. The notices disappeared in a breaking change in v2.37337.1 on 2026-10-13; replacements were listed under v1.40609.0.